**Comparing the two responsibilities of a live agent's owners**

In the playbook that Anthropic's forward deployed engineering (FDE) team uses for enterprise agents, the owners of a live agent are responsible for two key things: measuring the agent, and keeping the agent and the SOP (standard operating procedure) in step.

| | Measuring the agent | Keeping the agent and the SOP in step |
|---|---|---|
| What the owners do | They run sampled QA on live output and set alerts on drift and on cost per case. | They keep the agent's instructions matched to the procedure. |
| When something changes | They run regression evals on every change, including model upgrades. | They update the agent's instructions at the same time as the procedure. |
| What flows back | A case that reviewers find the agent got wrong is added to the golden dataset. | Each decision that subject matter experts make during the build goes back into the SOP. |
| Result | The next change is tested against that case. | The agent does not work from old and new guidance side by side, and the enterprise gets sharper procedures for its people as well as its agent. |

The golden dataset is the set of real cases, with inputs and expected outputs, against which the agent is measured.

The agent that these owners look after is only one output of the playbook. The FDE team argues that a repeatable process is as valuable an output as the agent itself. It lists seven others: use case prioritization checkpoints, MCP servers, an agent runtime, an eval suite, an acceptance criteria framework, runbooks, and a team that has been through the loop once and has a deeper understanding of the agent build methodology.